An MCP server URL, as added to an agent in self-hosted Claude Managed Agents through the MCP connector, tells the agent where a Model Context Protocol (MCP) server's tools are. This URL has to use HTTPS. One case is excepted: a host that is a loopback address. Its host must also be listed in `mcp.allowed_hostnames` before the agent is saved.